At a logistics company, Tomasz Wieczorek is the Enterprise Owner for Claude. He has learned that chat and Cowork are being combined, and he has started assembling his own plan from scattered notes and forwarded messages. He wonders whether any material exists for people in his role, and whether it covers the whole move or only the announcement.

It does exist. Claude Academy offers a collection titled "Move your organization to unified Claude." Unified Claude is the single experience that brings chat and Cowork together. The collection is written for three audiences: Enterprise Owners like Tomasz, admins, and security teams. It starts at the first read about the change and continues through full rollout, in four stages. Tomasz can follow it himself and share it with his admins and security colleagues, since all three groups are its intended readers.